Rate limiting can occur at two points around a cron-scheduled deployment in Claude Managed Agents (beta), and the two are treated differently. Inside a session, limits on API calls are dealt with by the session itself. At trigger time, before a session exists, there is no retry: a nightly job limited tonight tries again tomorrow night, at its next occurrence. The lost attempt is logged immediately as a deployment run (the record kept for every trigger attempt) whose error type is `session_rate_limited_error`.